The token issued by fallback credit, a Claude Messages API beta (`fallback-credit-2026-07-01`), does two jobs after a refusal. Its first job is financial: a retry on a different model costs less when it carries the token. Its second job concerns the answer itself, because the token can let the second model complete a response that the first model left partway written. Completion is available when the refusal's `stop_details` has `fallback_has_prefill_claim` set to `true`. Some refusals include no token at all.